**Can one Compliance Access Key cover all of our Claude Enterprise organizations?**

*We have several linked organizations under one Claude Enterprise parent. Do I need a separate Compliance API key for each?*

Not necessarily. A Compliance Access Key has its reach fixed when it is created, and there are two choices. A key made for the parent organization can access every organization under that parent. A key made for a single organization can access that one organization and nothing else.

The two kinds come from different procedures. The ordinary key-creation steps on the API settings page in claude.ai do not produce a parent-wide key. To get one, use the procedure for keys under Centralized Management, at admin.claude.com. Decide which coverage you want before you create the key.